**Three limits of the matter-close skill**

Anthropic's claude-for-legal repository includes a litigation-legal plugin for in-house counsel, and within it a skill named matter-close. The skill records how a matter (a dispute in the portfolio) ended and archives it out of the active portfolio. It also names three things that it does not do.

The first is deletion. A closed matter keeps its row in `_log.yaml`, the plugin's matter log, and its files remain on disk. The skill explains the retention by describing closed matters as "the training set for the portfolio's judgment." This fits its stated purpose, which calls the outcome the single most valuable data point the portfolio generates, because it calibrates the risk framework for future matters. The `/portfolio-status` command filters closed matters from active rollups, so keeping them does not crowd the view of live work.

The second is re-opening. Disputes sometimes return through an appeal or related litigation. In that case the skill does not revive the closed record. It says to open a new matter, and to have that new matter reference the closed one in `matter.md`, the file that holds a matter's intake context.

The third is supplying lessons that the user never stated. Closing normally includes two or three sentences on what was judged correctly, what was misjudged, and what intake should have flagged earlier, and the skill notes that future counsel will reread this part. When a user skips it, Claude is instructed to leave the lessons empty rather than invent them.